**Q: I'd like to advertise my project's files as a resource template on an MCP server, with an icon and a friendly title. Is there a sample result I can copy from?**

This `ListResourceTemplatesResult`, the result of `resources/templates/list` in Model Context Protocol version 2026-07-28, does that:

```json
{
  "resultType": "complete",
  "resourceTemplates": [
    {
      "uriTemplate": "file:///{path}",
      "name": "Project Files",
      "title": "📁 Project Files",
      "description": "Access files in the project directory",
      "mimeType": "application/octet-stream",
      "icons": [
        {
          "src": "https://example.com/folder-icon.png",
          "mimeType": "image/png",
          "sizes": ["48x48"]
        }
      ]
    }
  ],
  "nextCursor": "next-page-cursor",
  "ttlMs": 3600000,
  "cacheScope": "public"
}
```

One template, `file:///{path}`, is listed with a 48x48 PNG icon. The `nextCursor` token signals that more results may be available. A `ttlMs` of 3600000 makes the result fresh for one hour, and `"public"` lets clients and intermediaries serve the cached copy across authorization contexts.